The analyzer's brief, in eval hill-climbing of a Claude-powered app, sets the terms for the subagent that reads train transcripts and proposes the round's change. It names the target metric and whether higher or lower is better, the guardrail metrics that must not regress, the off-limits list and the approximate noise floor (chance variation) on the target. The relevant template lines read:

```
This round's target is <metric> (<higher|lower> is better); <guardrail metrics> must not regress.
The off-limits list is: <...>.
The noise floor on <metric> is about <±X>
```